**Self-check quiz: names to recognize in Claude Managed Agents**

Cover the answers and try each question first.

**1. A tool configuration says `always_ask`. What kind of value is that, and what are its siblings?**
It is a permission policy type. The complete set is `always_allow`, `always_ask` and `auto`.

**2. How many outcomes can `auto` lead to?**
Three.

**3. True or false: one policy must cover all of an agent's tools.**
False. Permission policies are configurable per tool, and custom tools, meaning those that the developer defines, have policies too.

**4. Where would `evaluated_permission` and `evaluation` turn up?**
On events. Both are event fields connected with permission policies.

**5. Which two settings restrict web search and web fetch?**
`allowed_domains` and `blocked_domains`. They follow rules, and they can produce validation errors.

**6. Are those two lists the only web controls in a session?**
No. `allowed_hosts` applies within a session as well, and so do the web settings that the organization has in the Console.

**7. Someone types `ant beta:worker poll`. Which feature are they working with?**
Self-hosted sandboxes. `ant` is the Anthropic CLI, and `ant beta:worker run` is its other worker command for this feature.

**8. Which names go with memory stores on a self-hosted sandbox?**
`ANTHROPIC_WORK_SECRET`, `memory_sync_interval` and `memory_sync_deletions`.

**9. What role can webhooks play for a self-hosted sandbox?**
Self-hosted sandboxes support webhook-driven wake.